An IT lead who maintains a team's Claude plugins wants to know which wording is tied to the telephone material in the Zoom plugin, so he can tell colleagues how to phrase their requests.

The answer is in the header of `build-zoom-phone-integration`, the Zoom Phone reference skill in the partner-built Zoom plugin in Anthropic's knowledge-work-plugins repository. The header lists these trigger phrases:

```yaml
triggers:
  - "zoom phone"
  - "phone smart embed"
  - "zoom phone api"
  - "zoom phone webhook"
  - "call history"
  - "call handling"
  - "zoomphonecall"
  - "zoomphonesms"
  - "phone crm integration"
  - "call element"
```

Some phrases name the product directly. Others name a task or record type, such as "call history", "call handling" and "call element". Two of them, "zoomphonecall" and "zoomphonesms", are the names of the URI schemes that the skill uses for click-to-dial and SMS launch.